**I have a raw single-cell file and want to end up with differential expression results. In what order does the Bio-Research plugin's scvi-tools skill suggest running things?**

The skill's example workflow, in Anthropic's knowledge-work-plugins repository, goes through five scripts in sequence:

1. `validate_adata.py` validates the input data.
2. `prepare_data.py` prepares it, with quality control (QC) and selection of highly variable genes (HVGs).
3. `train_model.py` trains the model.
4. `cluster_embed.py` clusters and visualizes the trained data.
5. `differential_expression.py` runs differential expression.

Validation comes before any preparation, and clustering comes before differential expression, which in the example groups cells by Leiden cluster. The workflow begins with `raw.h5ad` and finishes by writing `results/de.csv`. All five scripts are in the skill's `scripts/` folder.